A program manager at a federal civilian agency wants her team to try an AI model from Anthropic, and she needs to know whether a cloud platform offers it under government security authorizations. Anthropic answered that question on April 2, 2025, when it announced that Claude models were authorized for FedRAMP High and DoD Impact Level 2 (IL2) workloads through Google Cloud's Vertex AI platform. FedRAMP, the Federal Risk and Authorization Management Program, is a standardized approach to security assessment for federal cloud services, and IL2 is a Department of Defense level. According to Anthropic, the two authorizations let federal civilian agencies and defense organizations use Claude while meeting their strict regulatory compliance requirements. Her team would reach the models through Google Cloud's Assured Workloads.